Platform is a filter on Claude cost optimization. Code may target the first-party Anthropic API, Claude Platform on AWS, Claude Models on Google Cloud (Anthropic managed), Bedrock, Vertex or Foundry, and feature availability varies among them. A lever is a change that lowers spend, such as prompt caching or batch processing, and it is a candidate only where the platform offers the feature behind it. The `/claude-api cost-optimize` workflow therefore records the platform as part of the scope in Step 0.